Comparing quoted hours with actual hours after a job closes is not built yet in the Claude for Manufacturing plugin's quote-build skill. The data for it is being kept, however. Each quote stores an operation record, and that record holds enough to match estimates to actuals by part, revision and operation, according to the skill's reference file `hours-ladder.md`.